**Q: For slow startup in Zoom Apps SDK camera mode, the Zoom plugin's guide just retries forever at a fixed interval, doesn't it?**

It doesn't. The retries are capped and the waits grow. Camera mode depends on CEF (Chromium Embedded Framework), which needs time to initialize, and the guide in the Zoom plugin of Anthropic's knowledge-work-plugins repository solves that race with exponential backoff. Its `drawWithRetry` helper makes up to five attempts by default and waits `200 * Math.pow(2, i)` milliseconds after a failed one: 200 ms, 400 ms, 800 ms and so on. If the last attempt fails, it rethrows the error.

```javascript
async function drawWithRetry(drawFn, maxRetries = 5) {
  for (let i = 0; i < maxRetries; i++) {
    try {
      await drawFn();
      return; // Success
    } catch (error) {
      if (i === maxRetries - 1) throw error;
      await new Promise(r => setTimeout(r, 200 * Math.pow(2, i)));
    }
  }
}
```